**Q: Hi! First week with the Claude API. Claude Fable 5.1's explanations are heavier going than I'd like. What do I tell it, and where do I put that?**

Name the anti-pattern and define it. The term is "mannered prose": metaphor and flourish substituted for direct statement. Give a contrast, such as "a dial worth turning" where "a parameter worth varying" would do, or "this point earns its keep" for "this point still matters." Then tell the model to use the literal phrase whenever one is available.

A user message is the preferred location, and the system prompt is the alternative. If you want something quick, this short version also tends to work with Claude Fable 5.1:

```text
Please remove all mannered prose.
```